`open_pull_request` is the custom tool that the host answers in the Sentry autofix quickstart for Claude Managed Agents. It returns an error naming a commit that "would close or resolve an issue" when the message has fix, close or resolve followed by an issue reference, or by a hyphenated word Sentry would read as a short ID, as in `Fix off-by-one`. The agent prompt asks for other verbs, so such a message is a slip or an injection. The agent recreates the commits on a new branch, and repeated cases call for reading the Sentry event for injected text.